The COPPA 2025 amendments appear under children's online safety in the Product Legal Currency Watch, a file in the claude-for-legal product-legal plugin last verified on 2026-05-10. According to that file, the amendments had a compliance deadline of April 22, 2026. It summarizes them in four points: biometric identifiers and government IDs are now "personal information"; third-party disclosure tied to targeted advertising requires separate consent; an information security program is mandatory; and indefinite retention is prohibited.